To give Code users faster, higher-priced responses on Google Cloud's Agent Platform, an administrator of Claude Desktop on third-party (3P) 20.10192.0 or later lists Claude Fable 5.2 and sets `inferenceVertexRegion` to one of three values: `global`, `us`, or `eu`. A deployment that reaches the Claude API with an API key has a different prerequisite, which is that the key's owning Claude Console organization permits fast mode. In either case, the model's entry in `inferenceModels` also needs `supportsFastMode` set to `true`.